Four events get a date in the plan: sprint start, a mid-sprint check-in, sprint end with its demo, and the retro, or retrospective. Risks get their own table, where each one is recorded with its impact (what happens) and its mitigation (what to do). These are the Key Dates and Risks tables in the output template of the `/sprint-planning` skill, found in the product-management plugin of Anthropic's anthropics/knowledge-work-plugins repository.